**How can I tell whether my company is controlling my settings?**

*I'm new here, and some Claude Code settings won't budge no matter what I put in my own settings files. Is IT overriding me, and how would I check?*

That may be the explanation. When an organization manages Claude Code, certain settings are decided centrally, and nothing in your own settings files can change them. These are called managed settings.

To check, run this command inside Claude Code:

```
/status
```

In the output, find the `Setting sources` line. It names the managed source that applies to you. If one is listed, your organization may be enforcing the setting that you can't change.